**Contents of the MCP Inspector secret store**

The MCP Inspector's secret store, its separate place for credentials, holds three kinds of values. The first is the OAuth tokens the Inspector acquires: access, refresh and IdP (identity provider) session tokens. The second is client secrets, meaning the OAuth client secret of each server and the enterprise IdP client secret entered in Client Settings. The third is the `env` values of each stdio server. Saving a server entry leaves every `env` key in `mcp.json` with an empty value and sends the real value to the store.